**How `max_list_cost.amount` is written**

`max_list_cost.amount` expresses a Claude Managed Agents (beta) budget, the cap on a session's spend, as a count of US cents. The value is a whole number inside a string.

| Value | Meaning |
| --- | --- |
| `"125"` | $1.25 |
| `"500"` | $5 |

Java and PHP spell the field `maxListCost.amount`, while C# and Go spell it `MaxListCost.Amount`. Because the number has to be whole, convert dollars to cents before writing it.